# Tools and Resources in MCP: Who Decides What Happens

A Model Context Protocol (MCP) server is a program that exposes capabilities to AI applications. Two of its building blocks, tools and resources, differ in what they provide and in who directs their use.

**Tools are model-controlled.** A tool is a function, such as one that sends an email or creates a calendar event. The model decides when a tool should be called, and the AI application then sends that call to the MCP server. Model control does not remove people from the process, because MCP emphasizes human oversight. For trust and safety, an application can give users control through mechanisms such as these:

- Showing the available tools in the UI, so users choose whether a tool is offered in a particular interaction
- Presenting an approval dialog for an individual tool execution
- Providing permission settings that pre-approve certain safe operations
- Keeping activity logs that list every tool execution together with its result

**Resources are retrieved by the application.** A resource gives structured access to information. The data can come from files, APIs, databases, or any other source that an AI needs in order to understand context. The AI application fetches the resource and hands the information to the model as context.

Each resource is addressed by a unique URI, for example `file:///path/to/document.md`. A resource can also declare its MIME type, a label for the kind of content it holds, so that the content is handled appropriately. The URI is always present, while the MIME type declaration is something a resource may add.

In a travel assistant, creating a "Barcelona Trip" calendar event is a tool call chosen by the model, which the user might approve in a dialog. Reading `file:///Documents/Travel/passport.pdf` is a resource retrieval carried out by the application.